**Q: Give me the checklist for putting an existing Claude Enterprise MCP tunnel on one more cluster with the Helm chart.**

Read the best practices for several installs, then work through three steps:

1. **Prerequisites.** Meet the Helm prerequisites, including the new cluster's IP allowlist entry and its outbound connections.
2. **Replica counts.** Pick `gateway.replicaCount` (default 2) for each cluster so that all installs together run at most three tunnel clients, one per pod or host. Where an existing cluster's count changes, apply that change in the cluster.
3. **Helm setup.** Start in a new directory and follow the Helm setup from start to end, using the count you chose. The setup instructions mark each step that differs for another install of an existing tunnel.